A roadmap can be constrained by decisions instead of by dates, and this way of leading is increasingly possible because AI harnesses have improved over the past two years. That argument is set against many engineering leadership "best practices," which were built around managing dates, timelines and priorities. It comes from the description of a webinar on moving toward a decision-constrained engineering organization: "How to Roadmap with Decisions Rather Than Dates," featuring Will Larson.